Claude Platform on AWS and Amazon Bedrock follow different rules for model retirement. Claude Platform on AWS is operated by Anthropic, and the dates on Anthropic's model deprecations page cover it. Amazon Bedrock is partner-operated and sets its own retirement schedule, which means a Claude model's lifecycle status and dates can differ there. Bedrock users should consult the model table for `bedrock-mantle` or the one for `bedrock-runtime`.